**Q: After triaging an AI use case that's already live, my instinct is to fix the old registry entry if there is one instead of adding another row. Does the claude-for-legal skill agree?**

It does. According to the use-case-triage skill in the ai-governance-legal plugin, retroactive triages (those run on a use case that is already deployed) often surface a superseded entry in the use case registry whose conditions have drifted from current practice. The skill says that updating that entry is usually the right follow-up rather than adding a new row. One more point applies when the retroactive classification comes out conditional: the skill says those conditions "should be confirmed in place now, not assumed."